**Q: Am I right that mabl's plugin is pitched at teams that want agent-speed development but still have to keep control over important applications?**

Yes, that matches the claim in the mabl plugin listing in the Claude marketplace. After describing how the mabl MCP server lets users and coding agents build, run and maintain end-to-end test suites with evidence retained for auditability, the listing says this "lets teams move at the speed of agentic development without giving up the quality, compliance, and control that business-critical applications require." It names three things that teams are said to keep: quality, compliance and control. The statement is the listing's own claim about the benefit of the mabl MCP server.